**Is there any side effect outside AWS that I should look for before our admin accepts the ZDR terms for Amazon Bedrock?**

There is one, and it depends on the Anthropic organization that you chose for the setup. Ask two questions about it. Does it have Legacy ZDR? Does it also serve end customers on Claude Platform? If both answers are yes, accepting the terms turns on zero data retention (ZDR) on Claude Platform as well, even though your goal was Amazon Bedrock. It covers every workspace there that doesn't have 30-day retention.

Only eligible end customers may be offered ZDR on the models that your terms cover, so separate eligible from ineligible traffic on Claude Platform first, and have the admin accept afterward.